**The five steps of dpa-review**

The `dpa-review` skill in Anthropic's privacy-legal plugin follows five steps when reviewing a Data Processing Agreement (DPA). First, it loads the DPA playbook from `~/.claude/plugins/config/claude-for-legal/privacy-legal/CLAUDE.md`, and if that file still contains placeholders it stops and prompts setup. Second, it gets the DPA and determines the direction, meaning whether the organization is processor or controller. Third, it reviews term by term against the appropriate playbook row. Fourth, it runs a privacy policy consistency check. Fifth, it outputs a review memo with redlines, saved per house style.